A web page carrying a prompt injection could imitate the format that the Chat SDK × Claude Managed Agents quickstart uses for its research card, since agent-authored text and the card share one renderer in the browser. To contain this, the page insists on numeric stats and a correctly shaped session ID before any of the JSON is made into a link. What remains possible afterwards, according to the quickstart's `skill.md`, is at worst a cosmetic box that points to the Anthropic Console. The format under this strict check is the fenced ` ```card ` block.